**Q: How can the Claude API tell which model wrote a thinking block? I send my history back and never label the turns.**

The label travels with the block. Each `thinking` block has a `signature`, and the signature records three things:

- the model that produced the block,
- the conversation record,
- the previous thinking block.

So when you replay a history that mixes turns from, say, `claude-opus-5` and `claude-fable-5-1`, the API learns each block's origin from its own signature. It uses that recorded model to decide whether the model now handling the request can read the block. The conversation record serves a separate purpose: it lets the API verify that the conversation before the block is unchanged.